**A few requests in my Claude batch came back as errors. My plan was to retry them all unchanged. How do I see what went wrong in Go, and is a blanket retry fine?**

Look at the error type before retrying. In the Anthropic Go SDK, a failed request from the Claude Message Batches API is an `anthropic.MessageBatchErroredResult`. The API error is nested two levels down, at `r.Error.Error`, which has `Type` and `Message` fields:

```go
switch r := result.Result.AsAny().(type) {
case anthropic.MessageBatchErroredResult:
    fmt.Printf("[%s] %s: %s\n", result.CustomID, r.Error.Error.Type, r.Error.Error.Message)
}
```

`result` comes from the `ResultsStreaming` loop. When the type is `"invalid_request_error"`, the request has to be fixed before you resubmit it, so leave those out of any unchanged retry and read `r.Error.Error.Message` for the details.